"Remove a supplier's old price files once their new catalog is live" is the standing instruction for a restaurant group's purchasing agent. The agent checks by fetching supplier webpages, and the developer wonders how much a misleading page could do.

In Claude Managed Agents (beta), the `auto` permission policy has the server weigh your intent when it evaluates each call. A tool result, a fetched webpage, an MCP server's response, or a message between session threads does not count as intent; what you post in `user.message` events does. The server can still read that other material as part of the session, and it can influence a later decision.

The instruction above also sets a condition. A tool result can count as evidence that a condition in a `user.message` is met, so a page that falsely says the catalog is live could lead the server to allow the removal. If a person must review those calls, set `always_ask` on that tool.